`connectRTMS` is the function in the low-level RTMS connection example of the Zoom plugin, in Anthropic's knowledge-work-plugins repository. It is Node.js code built on the `ws` and `crypto` modules, and it starts by reading its inputs from the webhook payload:

```javascript
const WebSocket = require('ws');
const crypto = require('crypto');

async function connectRTMS(webhookPayload) {
  const { server_urls, rtms_stream_id } = webhookPayload;
  const idValue = webhookPayload.meeting_uuid || webhookPayload.session_id;
  // ...
}
```

Meetings and webinars supply `meeting_uuid`, while Video SDK supplies `session_id`.